**Reading a single argument in a Claude Code custom command**

A custom command in Claude Code sometimes needs one particular argument out of those passed to it. Version 2.1.19 made two changes for this case. It moved indexed access away from the dot notation `$ARGUMENTS.0` and over to brackets, and it introduced a shorter numbered way to refer to individual arguments. From that release, the indexed form was written `$ARGUMENTS[0]`, and the shorthand ran `$0`, `$1`, etc.